**Where to turn on imported items in Claude Desktop on third-party (3P)**

**Plugins > Your plugins > Show all** is where a user turns on plugins and skills that arrived turned off from an export file. They appear under **Not active**, and the user enters any keys or settings that a plugin needs. **Scheduled** in the Claude tab handles imported scheduled tasks, and a task that used folders or files needs them chosen again. **Scheduled** in the **Code** tab handles Code scheduled tasks. Turn a task off on the old device first, or both devices run it.